The LOIS connector for Claude connects Claude to LOIS, the legal AI assistant made by Filevine. With it, a user can ask about the documents in one Filevine matter from inside Claude and receive an answer drawn from those documents. There is no need to open the LOIS console to do this. A Filevine account with the LOIS product is required.